**Where a list like -0.054, 0.015, ... comes from**

A long run of decimals, none lower than -1 or higher than +1, is what comes back when a piece of text is embedded. The first chunk of a report, for instance, might yield values starting -0.054, 0.015. Those values stand for various qualities or features of the text that went in. The component that receives the text and returns the list is an embedding model, and the list itself is the text embedding, as taught for retrieval-augmented generation in the Claude Academy course "Building with the Claude API".